Staff at a mid-sized manufacturer use Claude inside their spreadsheets, documents, presentations, and email. The IT administrator who runs the company's Claude Enterprise plan has just taken over the role, and he wants to know where to look at the protections that govern Claude in those four apps.

The place to go is the security center. The Claude changelog states that Claude Enterprise admins can now review the security controls for Claude in Excel, Word, PowerPoint, and Outlook there. All four apps that his colleagues use are on that list, so the security center answers his question for each of them. The capability is described for admins on Claude Enterprise, which is the role and plan he holds.